**Q: What files do I actually get from Claude Desktop's template export? I need to know what to look for.**

That depends on the **Format** checkboxes in **Developer → Export Configuration Template…**:

- **Group Policy template (ADMX)** saves `Claude-ADMX.zip`, containing `Claude.admx` and `en-US/Claude.adml`.
- **Profile Manifest (.plist)** saves `com.anthropic.claudefordesktop.plist`.
- Selecting both saves `Claude-Configuration-Templates.zip`, which bundles all three files.

Every checkbox starts out selected, so if you don't clear a format you'll end up with the combined `Claude-Configuration-Templates.zip`. These files describe the settings that your device management tool can set for Claude Desktop, and they contain no values.